After switching on the outbound proxy, the developer of a plugin directory for a music player wants a two-minute smoke test. She runs self-hosted Claude Managed Agents, the proxy is the egress gateway (`cma-egress`), and her vault holds an environment variable credential named `GITHUB_TOKEN` that lists `api.github.com`.

She creates a session with that credential's vault and asks the agent to run two commands:

```bash
printenv GITHUB_TOKEN
curl -sS -H "Authorization: Bearer $GITHUB_TOKEN" https://api.github.com/user
```

The first should print a placeholder beginning with `cma_ph_`, which shows that the sandbox doesn't hold the token. The second should print the profile of the GitHub account that owns the token, which shows that the gateway swapped the placeholder for the real value on the way out. A request to a host missing from the allowed list is refused with `403`.